**Sealed Safety Data, defined**

Sealed Safety Data is the term that Enterprise Frontier Safeguards (EFS), a Claude Platform beta, uses for three things: prompts, responses and model reasoning. Anthropic encrypts them in its own format and sends them to the location chosen under the workspace's **Sealed Safety Data storage** setting. Storing the data in your own bucket gives your team no ability to read it. Material meant for your team, namely Transcripts and Safety Cases, has a different storage setting.